**Finding leftovers written for an older model**

Arjun's travel-booking assistant has been through several model changes. He suspects that some prompt wording, and some code that trims conversation history, were workarounds for models he no longer uses, but he can't tell which parts.

Two subcommands of Claude Code's bundled `/claude-api` skill cover this, each for a different layer:

- `/claude-api prompt-audit` examines text. It flags instructions written for older models in prompts, skills and tool descriptions. It needs Claude Code v2.1.221 or later.
- `/claude-api harness-audit` examines code. It flags context management and other agent harness code (the code that runs the agent around the model) written for older models. It needs v2.1.335 or later.

Both propose their fixes as a diff. Arjun types the first at the Claude Code prompt for his prompt wording and the second for his history-trimming code, then reviews each diff.